Async tools in Claude Managed Agents loosen an ordering rule for `system.message`, the event that appends system context mid-session. Ordinarily, while a session is idle with `stop_reason: requires_action` and blocked on `user.custom_tool_result` or `user.tool_confirmation`, a `system.message` must trail a tool result event in the same request. With async tools, it can also follow a `user.message` in the same request.